**`session_ids[]`, `user_profile_ids[]`, `workspace_ids[]` and `slack_channel_ids[]`**

These four filters belong to the Claude API's beta Get Token Usage By Dimension endpoint, `GET /v1/organizations/analytics/usage`, and each takes up to 100 items. `session_ids[]` selects Claude Managed Agents sessions by tagged session ID (`sesn_...`). `user_profile_ids[]` selects user profiles (`uprof_...`), and `workspace_ids[]` selects workspaces (`wrkspc_...`). `slack_channel_ids[]` keeps usage originating from specific Slack channels. Per-item values come from the matching `group_by[]` dimensions `session_id`, `user_profile_id`, `workspace_id` and `slack_channel_id`.

```
GET /v1/organizations/analytics/usage?starting_at=2026-03-01T00:00:00Z&workspace_ids[]=wrkspc_...&group_by[]=workspace_id
```